A code reviewer facing a list of unfamiliar Zoom permission names wants a way to read them without looking up each one. These names are OAuth scopes, and the scopes reference in the partner-built Zoom plugin for Claude (anthropics/knowledge-work-plugins) describes their pattern, where `resource` stands for something like `meeting` or `webinar`:

```
resource:read
resource:write
resource:master
resource:read:admin
resource:write:admin
resource:master:admin
```

`resource:read` means read-only access, `resource:write` means read and write access, and `resource:master` means full access including delete. Each of these three is limited to the current user. Adding `:admin` keeps the access level the same and extends it to all account users. She can therefore read a name in parts: the resource, the level, and whose data it reaches. `webinar:read:admin`, for instance, is read-only webinar access across all account users.